**Q: What's `manifestSha256` for in Claude Desktop on 3P? Isn't that the checksum of each plugin zip?**

It is the checksum of the manifest, not the zips. In an `allowedPluginMarketplaces` entry whose `source` is `url`, `manifestSha256` gives the SHA-256 of the `marketplace.json` file to accept, and any other file is refused. Each zip's own `sha256` is listed inside `marketplace.json`.

```json
{
  "source": "url",
  "url": "https://plugins.example.com/marketplace.json",
  "manifestSha256": "<SHA-256 of marketplace.json>",
  "installationPreference": "auto_install"
}
```

Public hosts need this field for plugins to install automatically, that is, with `installationPreference` set to `auto_install` or `required`. Because only the matching file is accepted, an edited `marketplace.json` needs an updated hash in the entry.